**Q: My MCP server only exposes tools. I assume that's fine and I'm not missing something mandatory?**

That assumption matches the guidance in the `build-mcp-server` skill, which ships in the `mcp-server-dev` plugin of the anthropics/claude-plugins-official repository. Its `resources-and-prompts.md` reference says that most Model Context Protocol (MCP) servers only need tools, the primitive that Claude decides when to call.

The other two primitives are resources (data that the host application chooses to load into context) and prompts (templates that the user picks as slash commands or menu items). The reference advises reaching for them when the shape of your integration doesn't fit "Claude calls a function." If it does fit that description, tools cover it.